**Q: MCP webhooks are already HMAC-signed. Why does the server also have to "verify" my endpoint before sending anything?**

Signing and verification solve different problems. In the MCP Events extension (SEP-3415, 2026-10-05), the client supplies the HMAC secret. That stops a third party from being deceived by forged deliveries, but not from being flooded: an attacker can subscribe a victim's URL with an attacker-chosen secret, and the victim still receives every POST.

A server therefore MUST NOT begin delivering to a callback URL until the endpoint's intent is confirmed by one of four means:

1. A verification handshake, in which the endpoint echoes a challenge nonce.
2. A match with a server-configured allowlist.
3. Prior out-of-band verification, such as confirmation in the server's dashboard.
4. A receiver-published well-known document, `/.well-known/mcp-webhook-receiver.json`.